**Max number of files per Claude Managed Agents session? And is there a special batch syntax for mounting them?**

The ceiling is 500 files for each session. No separate batch form is needed: the `resources` array that you pass when creating the session takes one entry per uploaded file. In Python:

```python
resources = [
    {"type": "file", "file_id": "file_abc123", "mount_path": "/data.csv"},
    {"type": "file", "file_id": "file_def456", "mount_path": "/config.json"},
    {"type": "file", "file_id": "file_ghi789", "mount_path": "/src/main.py"},
]
```

Each `file_id` comes from a Files API upload, and each `mount_path` is rooted under `/mnt/session/uploads/` in the sandbox, with parent directories such as `src` created automatically. Claude Managed Agents is in beta and uses the `managed-agents-2026-04-01` header.